`delete:compliance_user_data` is the extra scope that the Compliance API's delete endpoints for claude.ai content require. It supplements `read:compliance_user_data` and does not replace it, so a Compliance Access Key used for deletion holds both. No retrieval call needs the delete scope: fetching chats, files, projects and project attachments is covered by `read:compliance_user_data` alone. All of these endpoints, for retrieval as well as deletion, are available only to Claude Enterprise organizations.